**Q: Our team lives on calls. My understanding is that the Fathom plugin for Claude only pulls in meeting summaries, not the actual transcript. Is that right?**

No, it covers more than summaries. The Fathom plugin for Claude gives access to three kinds of meeting material: summaries, transcripts and action items. Its tool list includes both get_meeting_summary and get_meeting_transcript, so the full transcript is available alongside the shorter summary. According to Fathom's listing in the Claude marketplace, the point of this access is that a user can ask questions and build deliverables "grounded in what was actually said on your calls."